**An overnight tagging run with a morning deadline**

*Q:* I'm new to this. My script sends product descriptions to the Claude API one after another for tagging, and it isn't done by morning. Nobody cares how long one item takes, only when the whole thing ends. What should I change?

*A:* Two things help when a job's finish time is what matters. Send independent tasks concurrently instead of in sequence, and, where the task allows it, pack several items into a single request. After that, your rate limits are what bound the job's duration. Packing carries a risk: the model now reads several descriptions together, which is a different input than before. Check quality per item on your eval before adopting it.